**Q: Am I right that the Pin-writing part of MakeBox for Pinterest lets me see a Pin before it goes live?**

You are. In the MakeBox for Pinterest plugin for Claude, `create-pin` writes one Pinterest Pin, which can be an image, a carousel or a video, using the facts and media that you supply. It then shows the Pin to you for approval. After that step there are two routes: the Pin is published right away, or it is scheduled for later through MakeBox for Pinterest. The component works on a single Pin; planning a calendar across several days and boards belongs to `plan-pin-schedule`.